A team reaching Claude Models on Google Cloud (Anthropic managed) through the `ant` command-line tool sets up Google Application Default Credentials first, since the CLI relies on them there instead of an API key or the `ant auth login` sign-in. Two identifiers are then set: a project ID and a workspace ID. They can live in the environment as `ANTHROPIC_GOOGLE_CLOUD_PROJECT` and `ANTHROPIC_GOOGLE_CLOUD_WORKSPACE_ID`, or be passed on the command as `--google-cloud-project` and `--google-cloud-workspace-id`.